**How would I get if/else logic and a final merge step into the plans that the model makes in Claude's orchestration mode example?**

You would extend the harness, since the example is deliberately small. Its Workflow tool, which runs subtasks as parallel subagents, accepts a flat list of subtask strings and nothing richer, and the Python helper's signature reflects this:

```python
def normalize_subtasks(raw) -> list[str]:
```

A production harness typically adds sandboxed orchestration scripts. The model emits a short orchestration program that can contain branching, loops and reduce steps, such as your merge, and the harness executes it inside an isolated interpreter. The isolation has to be built too, because the example itself runs model-written bash commands on your machine with no sandbox.